Raw media can move in two directions in a Windows video application built on Zoom: it can be captured as raw audio/video (PCM, YUV I420), and it can be injected as virtual audio/video. Cloud recording, live streaming and full control of the video session sit alongside those capabilities. All four appear as features of the Zoom Video SDK for Windows in the `video-sdk/windows` skill of the partner-built Zoom plugin for Claude.